Twenty minutes before a board meeting, a first-time chief executive notices a claim in his slides that he isn't sure about. He also has a dense investor memo that he needs boiled down to one line.

For jobs this small, Anthropic's Founder's Playbook points founders to Chat, the Claude surface meant for quick exchanges without leaving the app already in use. The guide recommends it for a question, a rewrite, or a quick brainstorm, and gives the reason as "Fast, conversational, no setup."

Both of his problems match the guide's own examples: sanity-checking a claim before a board meeting and pulling the one-sentence takeaway from an investor memo. A third example is making sense of a long Slack thread with the team. Work that draws on many files and ends in a finished document belongs in Claude Cowork instead.